Output that matched what an engineer with deep AI expertise would build was the bar that Cresta's agent builder reached before it was turned into a product. Until then it ran as an internal tool at the company. The builder is Conductor, which uses the Claude Agent SDK as its harness, and the Cresta team cites this history when it recommends that teams dogfood their products, that is, use them in-house first.